**Four Ways to Use Claude in Snowflake, Compared**

Snowflake's Claude Marketplace listing names four capabilities. Three are Snowflake products powered by Claude, and the fourth is an API for adding Claude to a customer's own software. They differ in what the user does and in what the listing claims for each.

| Capability | Product | What the user does | What the listing says about it |
|---|---|---|---|
| AI-assisted development | Snowflake CoCo | Writes, debugs and deploys data pipelines and applications | A schema-aware coding assistant built for the customer's Snowflake environment |
| Natural language analytics | Snowflake CoWork | Asks business questions in plain English | Answers come from governed data, and every response is grounded in Snowflake's semantic layer |
| AI agent automation | Cortex Agents | Builds and deploys agents for multi-step data workflows | Agents run on governed data with observability and spend controls |
| Custom AI applications | Snowflake's inference API | Adds Claude to the customer's own applications and workflows | Data stays in Snowflake, and existing access controls apply automatically |

CoCo and CoWork have similar names but separate jobs. CoCo assists with code for pipelines and applications, while CoWork answers business questions.

Cortex Agents and the inference API both involve something the customer builds. With Cortex Agents, the result is an agent that automates a data workflow of several steps, from preparation to analysis. With the inference API, the result is the customer's own application or workflow with Claude added to it.